A museum's ticketing team inherits sessions from a partner's kiosk software and receives nothing but session IDs. Some of those sessions stop and wait for tool answers, and others keep going while calls are open. The team has been guessing which is which from a hand-kept list.

Claude Managed Agents (beta, header `managed-agents-2026-04-01`) reports it directly. The session response carries `async_tools`, spelled `asyncTools` in Java and PHP and `AsyncTools` in C# and Go. Code that handles a session that it didn't create checks this field to select how it answers calls. In Python:

```python
print(session.id, session.async_tools.type)  # sesn_01... enabled
```

When the type is `enabled`, the client acts on each call's own event and runs each call only once. The setting can't change after the session is created. The parsing should be lenient and tolerate a `type` or a field in `async_tools` that the code doesn't recognize.